# How to set the workflow size guideline in Claude Code

When Claude writes a dynamic workflow (a script that orchestrates many subagents), it aims for the number of agents given by the size guideline.

**1. See which size is in force.** Until you pick a value, the Dynamic workflow size row in `/config` marks its value as the default, and a workflow's `Running in background` line names the active size. That default is `medium`, except that it is `small` when you are signed in on a Pro plan with Claude Code v2.1.271 or later.

**2. Pick a value.**

| Value | Claude's target |
| :- | :- |
| `small` | Fewer than 5 agents |
| `medium` | Fewer than 10 agents |
| `large` | Fewer than 50 agents |
| `unrestricted` | No guideline; Claude sizes the workflow to the task |

**3. Apply it.** Select the value in the Dynamic workflow size setting in `/config`, or type the command form:

```text
/config workflowSizeGuideline=small
```

A third route is the `workflowSizeGuideline` key in any settings file:

```json
{
  "workflowSizeGuideline": "small"
}
```

The file's value takes precedence over `/config`, and Claude Code hides the `/config` row for as long as a settings file supplies one.

**4. Send a prompt.** The change takes effect on the next prompt.

Expect exceptions to the target. Claude receives the guideline as advice, so with `small` selected, a prompt that calls for a larger scale still overrides it. The runtime agent caps remain in effect regardless of the value, `unrestricted` included.